**Q: Command for recording a new leave in the employment-legal plugin? And do I have to pass details?**

The command is `/employment-legal:log-leave`, which runs the log-leave skill from the Employment Counsel plugin in Anthropic's claude-for-legal repository. Details are optional. You can run it alone:

```
/employment-legal:log-leave
```

Or you can follow it with a description of the leave, covering the employee or role, the leave type, the jurisdiction and the start date. The skill's own example does that in ordinary sentences:

```
/employment-legal:log-leave
Sarah (Sr. Engineer, works in California) just started FMLA today for a
serious health condition. Intermittent. No designation sent yet.
```

In both forms the purpose is the same: adding the leave to the leave register so that deadline tracking can begin.